**The Admin or Billing role in relinking customers**

The Admin or Billing role at a customer's organization is required when a Linked billing app (Claude Platform OAuth, beta) recovers from an archived operator service account, the account that bills linked customers. A person with one of those roles at each customer has to link again, so the developer should agree on a time with them before starting. The first recovery step is unlinking each linked customer in the Claude Console. The unlink endpoint can't do this, since it needs the archived account.